**Who holds retained data for Covered Models**

On Amazon Bedrock and on Google Cloud's Agent Platform, data retained for Covered Models remains inside the cloud provider's environment, and setup instructions come from that provider's documentation. Claude Platform on AWS is grouped with the Claude API, where Anthropic is the party handling it. Switching platforms changes who holds the data for Claude Opus 5.6 and versions 5, 5.1 and 5.2 of Claude Fable and Claude Mythos. It doesn't remove the rule behind it, the 30-day data retention requirement.